An engineering manager is taking over a project from a colleague named Priya and asks what Priya has said about the launch. He doesn't know whether it lives in a chat thread, an email or a shared document. The search skill in Anthropic's enterprise-search plugin addresses queries like this one: when a query mentions a specific person, Claude is told to search for that person's messages, docs and mentions across all sources. People are among the entities Claude picks out when it parses a query, alongside projects, teams and tools. For the manager, the search covers Priya's messages, her documents and the places where she is mentioned, in every tool he has connected, without his choosing one first.